**Decision guide: matching data to a skill in Windsor.ai for Web Analytics**

The Windsor.ai for Web Analytics plugin for Claude ships seven skills. Five are tied to particular data sources, and the right one depends on where the data lives.

**If the question concerns a GA4 (Google Analytics 4) website or app,** `google-analytics-4` applies. It analyzes sessions, users, new users, engagement and conversions/key events.

**If it concerns organic Google Search,** `google-search-console` applies. Its metrics are clicks, impressions, CTR (click-through rate) and average position.

**If it concerns a Google Business Profile location,** `google-business-profile` applies. It covers location views, clicks, calls, direction requests and search keywords, as well as reviews and ratings and local posts and photos. It also handles confirmed changes such as publishing or updating.

**If visits, pageviews or traffic sources are tracked in another analytics tool,** `product-analytics` applies. It reads from Microsoft Clarity, Matomo, Plausible, Piwik PRO, Yandex Metrica, Adobe Analytics, Amplitude and Mixpanel.

**If the question concerns rankings, keywords, backlinks or competitors,** `seo-tools` applies. That data comes from Semrush, Ahrefs, SE Ranking and Serpstat. The same skill reads Bing Webmaster Tools search performance and PageSpeed Insights data, so a question about Bing search belongs here.

The other two skills are `web-analytics-get-started` and `web-analytics-insights`, which are not named after any one data source or family of tools.